**Q: Does fast mode on Opus 4.6 miss out on the 1M context window in Claude Code? And can 1M be switched off altogether?**

It doesn't miss out, as of Claude Code 2.1.50 (February 20, 2026). That release changed Opus 4.6 (fast mode) to include the full 1M context window, so the idea that fast mode means a smaller window on Opus 4.6 stopped holding at that version.

Switching it off is possible too. Version 2.1.50 added an environment variable that disables 1M context window support:

```
CLAUDE_CODE_DISABLE_1M_CONTEXT
```

Both changes shipped on the same date: the larger window for Opus 4.6 in fast mode, and the variable for anyone who wants 1M context support disabled.